**Questions and answers: a Claude Code plugin's language server won't start or keeps dropping**

A plugin can connect Claude Code to a language (LSP) server for diagnostics and code navigation. These answers cover a server that fails at launch or gets disconnected later.

*Does installing the plugin install the language server?*
No. The plugin configures the connection and nothing more. Claude Code looks up the `command` value by name on the user's `PATH`, so the binary has to be installed separately.

*How can I tell that the binary is missing?*
Start Claude Code with `claude --debug`. A server whose binary isn't on the `PATH` fails to start, and the log contains `LSP server <name> failed to start`.

*My server prints a startup banner to stdout. Is that a problem?*
Yes. Claude Code reads everything on stdout as protocol messages, and it disconnects a server that writes anything else there. Banners and log lines belong on stderr.

*Are there limits on message size?*
Claude Code accepts up to 64 KiB of message headers and up to 32 MiB for a message body. A server that goes over either limit is disconnected.

*Does such a disconnect affect restarts?*
It does. For `restartOnCrash` and `maxRestarts`, the fields that control restarting, Claude Code counts the disconnect as a crash.

*How do I find which rule the server broke?*
Run with `--debug` and read the debug log, where Claude Code writes an error naming the cause.